**Analytics dashboard and APIs for unified Claude**

The Chat and Cowork unified analytics dashboard covers the unified Claude experience, which merges Chat and Cowork for Claude Enterprise organizations. It sits under Analytics > Chat and Cowork unified. New activity can take up to two days to show up there. On the programmatic side, existing keys work with the Compliance, Analytics, Cost and Usage, and Admin APIs.